**Letter to a colleague taking over the MCP tunnel project**

Hi Priya,

You asked how much work it takes to put MCP tunnels on our Kubernetes cluster with Anthropic's Helm chart. The feature is in research preview on Claude Platform, and the effort depends on how the chart authenticates to the Tunnels API.

I suggest programmatic access, which is also the recommended path. You create a Workload Identity Federation rule scoped to `workspace:manage_tunnels`, and the chart's setup component does the rest. It signs in with the cluster's projected ServiceAccount token, retrieves the tunnel token, generates a CA and server certificate, registers that CA with Anthropic, and writes the results to a Secret. None of us touches a secret by hand.

If we skip programmatic access, those jobs become yours. You would copy the tunnel token out of the Claude Console, generate the CA and server certificate yourself, register the CA in the Console, and load the credentials into the cluster as Secrets. Your workstation would need `openssl` 1.1.1 or later next to `helm` and `kubectl`.

Rotating the token later is a small edit under programmatic access. Raise this value in `values.yaml` by one, keep the quotes, and the rotation happens at the next upgrade:

```yaml
tunnel:
  tokenVersion: "1"
```

Whichever path you pick, file the firewall request early. The cluster needs outbound connectivity to `api.anthropic.com` on TCP 443, and to the tunnel edge on port 7844 using TCP as well as UDP.

Regards,
Tomas